An event-planning app wants a spinner next to lookups that are still waiting, and its developer searches Claude's response for some "pending" flag to drive it.

No such marker exists. When Claude calls a server tool (run by the Claude API) alongside a client tool (run by the app), the API defers the server tool. The way to spot that is a `server_tool_use` block whose `id` has no matching result block in the response. An `mcp_tool_use` block from the MCP connector behaves the same way. In plain Python, with `content` as the response's JSON `content` array:

```python
answered = {b["tool_use_id"] for b in content if "tool_use_id" in b}
waiting = [
    b for b in content
    if b["type"] in ("server_tool_use", "mcp_tool_use") and b["id"] not in answered
]
```

Server tool calls whose result block is in the same response are complete and need nothing from the app.